**`/subtask`**

`/subtask` followed by a task starts a fork in Claude Code, meaning a subagent that inherits the whole conversation so far. Claude Code names the fork from the task's first words.

```text
/subtask draft unit tests for the parser changes so far
```

The command works whether fork mode is on or off, though it isn't available when agent view is turned off. Fork mode is what lets Claude start forks on its own. It is on by default from v2.1.302, and in interactive terminal sessions from v2.1.232.